App Attest apps are limited to the Claude models that all customers can use, and any of those models may be called. Relaxed safeguards are unavailable, as are models that need special access, such as Claude Mythos models. An organization's access through the Cyber Verification Program or a similar program doesn't lift the limit, because anyone can install the iOS or macOS app.